Why might an account in Anthropic's Verification Portal lack a button for verifying it again? Either it's an Azure subscription, or it wasn't linked with the steps in "Link a cloud account". AWS accounts and Google Cloud projects linked with those steps do have one. Clicking it also links the account's new Claude Platform organization to your own, and you can't take that back yourself. The button is **Refresh**, shown when you open the account from the **Linked accounts** page.